**The orchestrator request in "Using Haiku as a sub-agent"**

The request that `generate_haiku_prompt` sends to Claude Opus 5.5 in the Claude Cookbook recipe "Using Haiku as a sub-agent" carries two notable instructions. It states that every sub-agent can see only one quarter's earnings report, and it asks for the prompt alone with no other output. The returned text is used directly as the prompt for the Claude Haiku 5.5 sub-agents. In Python, the message text is:

```python
f"Based on the following question, please generate a specific prompt for an LLM sub-agent to extract relevant information from an earning's report PDF. Each sub-agent only has access to a single quarter's earnings report. Output only the prompt and nothing else.\n\nQuestion: {question}"
```